Open-source projects that choose to join can have their software scanned for security flaws at no cost, through scans that Anthropic describes as thorough, periodic and run by its strongest models. Participation is opt-in. The service draws on what Anthropic learned while finding vulnerabilities with Claude in Project Glasswing. It is called OSS Scanner, and the October 8, 2026 article "Launching an opt-in vulnerability-finding service for open-source software" introduced it.